`release_notes` is an optional form field of Create Plugin (`POST /v1/organizations/plugins`), the Claude Plugins API endpoint through which Claude Enterprise organizations upload a new Plugin and its first version. It takes a string of up to 5,000 characters. The text is stored with the version and is shown in the version history in claude.ai.